"Should we buy this, and what would integration look like?" is the question an internal acquisition team brings to a target profile. Such readers know their own business already. What they lack is an analysis of where the target's products, customers, technology and operations overlap with theirs or complement them. A strategic story built for a pitch, which is what the IB/M&A (investment banking and mergers and acquisitions) profile offers, serves a different purpose. For this strategic-fit analysis, the S&P Global plugin's tear-sheet skill defines a separate Corp Dev tear sheet.